Before a marketing colleague adds a new tool to Claude, an IT administrator at a furniture retailer asks two plain questions: what comes in the package, and which outside service does it talk to? The tool in question hunts for dead links and missing images on the company site.

For the Broken Link Checker plugin, the Claude marketplace listing answers under "What's included" with two components. The first is Pagespool for Broken Links, which connects to `api.pagespool.com`. That is the address the administrator notes down. The second is `broken-link-checker`, which is meant to be used before checking a website or a page for broken links, dead links, 404 errors or missing images.

Her summary for the colleague is therefore brief: Broken Link Checker has two parts, and the listing shows a connection to `api.pagespool.com` for the Pagespool part.